A patient advocate reading a draft protocol sees plenty about notifying boards and agencies when something unexpected goes wrong. She asks where it says that the volunteers themselves will be told.

In the NIH/FDA protocol template used by Anthropic's clinical-trial-protocol skill (anthropics/healthcare repository), that place is Section 8.4.3, "Reporting Unanticipated Problems to Participants". Its instruction reads: "Describe how participants will be informed about UPs on an individual or aggregate level." UPs are unanticipated problems, which in the template's example definition are unexpected, related or possibly related to participation in the research, and suggest greater risk of harm than previously known.

The template supplies no example wording for 8.4.3, so the authors write their own. If it does not apply to the trial, they note it as not applicable. The heading stays either way, since the template asks that all its sections be included in the same order.